Prompts, responses, tool inputs, and tool results can all reach a Cowork OpenTelemetry collector even when the **User prompts** and **Tool inputs** checkboxes are clear, if events include the request and response bodies of model calls. The **Content capture** checkbox that adds those bodies is **Full model API traffic**, known as `rawApiBodies` in the `otlpContentCapture` key. Coverage varies by session: it arrives from Cowork sessions running on a user's computer, never from chats, and from only some cloud sessions, so assume neither outcome there. Cowork monitoring is a Team and Enterprise feature.